**Q: Surely `max` can't hurt quality on Claude Opus 4.7, it's only pricier. Right?**

Not quite. On some structured-output tasks, and on tasks that are less sensitive to intelligence, Claude Opus 4.7 at `max` effort can overthink. On most workloads it also adds significant cost for relatively small quality gains. Reserve that value of `output_config.effort` for frontier problems, and move up to it only when your evals show measurable headroom at `xhigh`.

When you do run Claude Opus 4.7 at `max` or `xhigh`, raise `max_tokens` to a large value. The model needs room to think and to act across subagents and tool calls. Around 64k tokens is a reasonable place to begin, and you can tune from there.